**Timeline of a buyer list, from research to outreach**

The buyer-list skill in the Investment Banking plugin of Anthropic's anthropics/financial-services repository orders its work on potential acquirers in six steps, and its tiers set the sequence of outreach.

**Research (steps 1 to 3).** The workflow first establishes an understanding of the target company, next identifies strategic buyers, and then identifies financial sponsors. Size is kept in check: the skill states that "a focused list of 30-40 well-researched buyers beats a list of 200 names". It also tells Claude always to ask the seller if there are buyers to include or exclude.

**Prioritization (step 4).** The candidates are ranked into three tiers.

**Contact mapping (step 5).** For every Tier 1 buyer, four items are recorded: the key decision maker (CEO, Corp Dev head, Partner); whether the relationship already exists, means cold outreach or needs an introduction; known preferences or constraints such as size, geography and structure; and the best channel for the approach.

**Output (step 6).** The deliverables are produced.

**First contact.** Tier 1 goes first. It holds 5-10 buyers with the highest strategic fit, proven acquirers with a clear rationale.

**Second wave.** Tier 2 follows, with 10-15 buyers whose fit is good but less obvious.

**If the process needs broadening.** Tier 3 is contacted under that condition. Its 10-20 buyers are possible but lower in probability.

**As the process progresses.** The list is updated, and feedback moves buyers from one tier to another.